Output rose 2x within a month or two, quality was higher, and bugs and issues did not rise 2x along with it. That is how the change at Salesforce, where thousands of engineers run teams of agents with Claude Code, was characterized by the company's President and CTO, Muralidhar Krishnaprasad. He made the claim as a guest on Office Hours with Boris Cherny, the claude.com interview series.